Enterprise Admin API keys, which belong to Claude Enterprise organizations, don't expire. The organization's IP allowlist (beta) adds no lifetime to them either, since it governs the addresses a key works from and not the length of time it works. The allowlist's coverage also has a condition: it applies to the Admin API and the Compliance API when the key in use covers only that one organization.